**Requests and identity in the Jira Cloud REST API**

Anthropic's GitHub repository anthropics/claude-tag-plugins contains a Jira plugin whose `jira-api` skill includes an endpoint reference for the Jira Cloud REST API. Every request in that reference is sent to `${JIRA_BASE}`, which stands for the site URL, for example `https://your-domain.atlassian.net`. The headers are these:

```
Authorization: Basic <base64(email:api_token)>
Accept: application/json
Content-Type: application/json
```

The first header is Basic authentication built from an email address and an API token, and `curl -u` assembles it automatically. `Content-Type` belongs on any request that carries a body.

Two APIs share the site. The Platform API sits under `/rest/api/3/` and is officially documented at `https://developer.atlassian.com/cloud/jira/platform/rest/v3/`. The Agile API sits under `/rest/agile/1.0/`, with official docs at `https://developer.atlassian.com/cloud/jira/software/rest/`.

A good sanity check is `GET /rest/api/3/myself`, which returns the authenticated user. Other people are reached through three further endpoints. `GET /rest/api/3/user` fetches a single user given an `accountId`. `GET /rest/api/3/user/search` accepts `query`, matched against name or email, along with `maxResults`. `GET /rest/api/3/users/search`, with the plural `users`, lists all users and is paged with `startAt` and `maxResults`.

The `accountId` is the identifier for a user everywhere in the API. Email addresses are not a dependable substitute: Jira Cloud hides them unless the user has made them public, so code should not rely on `emailAddress` being present in a response.